# Tracing a skill activation to its plugin in Claude Code telemetry

An administrator who wants to know which skills fire across the organization, and which plugin owns each one, reads `plugin.name` and `marketplace.name` on a Claude Code OpenTelemetry event. Those attributes accompany plugin skills, with one default gap: a plugin that isn't built in and doesn't come from an official-tier marketplace has them omitted unless `OTEL_LOG_TOOL_DETAILS` is `1`. The event carrying this information is `claude_code.skill_activated`.